**`core.easing` and `interpolate`**

`core.easing` is the module in Anthropic's slack-gif-creator skill that provides easing functions, giving smooth motion instead of linear motion in Slack GIFs. Progress `t` runs from 0.0 to 1.0 and is computed from the frame index `i`; `interpolate` then applies the chosen easing between a start and an end value:

```python
from core.easing import interpolate

t = i / (num_frames - 1)
y = interpolate(start=0, end=400, t=t, easing='ease_out')
```

Seven easings are available: linear, ease_in, ease_out, ease_in_out, bounce_out, elastic_out and back_out.